# Design note: two telemetry locks that need Claude Code v2.1.251

Claude Code exports OpenTelemetry data over OTLP to a collector. Since a developer's variables can conflict with an organization's chosen collector, Claude Code v2.1.217 or later removes conflicting developer-set values when managed settings, the administrator's configuration for all users, contain an `OTEL_EXPORTER_OTLP_*` variable. Two further cases require v2.1.251 or later. Sessions exporting to the Enterprise Admin Console's collector fall outside this note.

## The launcher can choose the endpoint

Managed settings are not the only origin of a fixed destination. The desktop app, or a runner for a self-hosted environment, can start Claude Code with an OTLP endpoint already present in its environment. Claude Code then clears developer-set variables just as it would for managed settings. Variables supplied by the app or runner are retained.

## Beta tracing has its own endpoint

With detailed beta tracing active, logs and traces don't pass through the logs and traces exporters. Claude Code sends them to `BETA_TRACING_ENDPOINT` instead, so that variable has a removal rule of its own. A developer-set value is dropped when a managed setting determines the destination of logs or traces. Examples include:

- a generic endpoint or credential
- an endpoint or credential for logs or traces
- an `otelHeadersHelper`

A managed endpoint or credential that applies only to metrics leaves the developer's `BETA_TRACING_ENDPOINT` alone.

## Scope of the mechanism

Removing a variable redirects telemetry and does nothing more. The data Claude Code collects is the same before and after a removal, so these locks govern delivery and are not a way to widen or narrow collection.